When a single condition is too broad, a search in the JIRA-like Canopy app can combine several using `AND`, `OR` and `NOT`, wrap parts in parentheses to group them, and sort the results ascending or descending with `ORDER BY field ASC/DESC`. For instance, conditions from the plan's examples can be chained like this:

```
project = "CAN" AND assignee = EMPTY ORDER BY due ASC
```

These operators belong to the JQL-like filter syntax in `prompts/canopy/BUILD_PLAN.md`, found in Anthropic's archived GitHub repository anthropics/riv2025-long-horizon-coding-agent-demo.